A successful response on the command line doesn't prove that the request went through Claude Models on Google Cloud (Anthropic managed), the Claude API as run by Anthropic and reached through your Google Cloud project. If another credential is configured on the machine, a tool version that lacks support for this offering can send the request to the Claude API with that credential. The other possible outcome is an authentication error. Both come from the same cause: such a version disregards the `ANTHROPIC_GOOGLE_CLOUD_*` environment variables. The fix is to install or update to the latest version of the `ant` CLI.